On her first week at a logistics company, Noor tries Claude Academy and sees a message that she hasn't been added to her organization yet. She refreshes and searches the settings for a way to join, without success. The message means her Claude account isn't yet attached to her organization's Academy access, and nothing inside Academy can change that. The person who can is the organization's Claude admin, so Noor asks that admin to add her. After the admin has done so, three steps remain on her side: she signs out of claude.ai, signs back in, and re-authorizes Claude Academy.